An investment firm that wants Claude connected to data providers such as Moody's, PitchBook, Morningstar, LSEG, S&P Global, or FactSet should know that a separate subscription may be required by each provider. The connectors for these providers, together with finance skills, come from Anthropic's financial services plugins, as described in its guide "The AI investment firm."